Safety, compliance, settlement and service delivery are four things that a VALID receipt verification result does not prove by itself. What such a result does prove is narrower: the receipt's integrity and authenticity, and only under the verifier contract. This limit comes from the Claude marketplace listing for OnChainDiligence, whose `verify_receipt` tool verifies receipt proofs for payments by autonomous agents.